Carrying context from one task to the next requires stored history, so Anthropic's proactive agent retains conversation history and its own memory, and it draws on the memory in the user's Claude account as well. The history and the agent's memory remain until the user deletes the agent's data, an option available at any time in the app's settings. For visibility, past and current work appears in a task list with a page per task, and the user can redirect a task while it runs. These are features of Claude Duet.